**Q: I'm matching a profile's GitHub grants by owner/name from the audit event. One name looks stale and another is just a number. Is the data broken?**

The data is fine, but you're matching on the wrong field. In a `github_access` entry of the Compliance API's `ccr_agent_proxy_profile_created` activity, `repo_ids` is the authoritative identity of the repositories that the Claude Code agent proxy profile can read and write to. These are numeric GitHub repository IDs, in the same order as `repos`, and access is enforced against them.

The owner/name strings in `repos` are display-only labels, populated when `access_mode` is "list". They were resolved when the event was recorded and may lag a repository rename, which can explain the stale name. A repository whose name is unavailable is listed by its numeric ID instead.